**Drop `thread` to let Claude Opus 5.5 cover for Claude Opus 5.6**

Sending the whole conversation with no `thread` parameter is how you fall back to a model that a message thread passed over. On a Claude Opus 5.6 thread, Claude Opus 5.5 might be such a model, and Claude Sonnet 5.5 might be on a Claude Sonnet 5.6 thread. The symptom is a refusal from the requested model with no error about fallback, because no other fallback model remained. The cause is silent skipping: in the Claude API message threads beta, the API ignores a fallback model for which it can't rebuild the conversation.